Claude usage billed as a native AWS service, and managed in the Amazon Bedrock console, comes from Claude in Amazon Bedrock. Claude API usage billed through AWS Marketplace points to a different product. Its administrators work in the AWS Console and, going through it, in the Claude Console at `platform.claude.com`. That product is Claude Platform on AWS.